Security roles enforce configurability and permissions when an AI assistant queries or interacts with a user's data on the Monk Finance Platform. Beyond those roles, control is maintained by authentication, authorization and risk mitigation features. Both claims come from the Claude marketplace listing for the Monk MCP server, the server whose tools perform that querying and interaction.